**Could an unreadable command file slip a plugin into the `contained` bucket because the server found nothing in it?**

No. Under today's rules in the Claude Enterprise Plugins API, a version with a command file or a skill's `SKILL.md` that could not be read never gets `reach: contained`. Two outcomes remain. If the version declares an MCP server or a CLI, it is `remote` despite the unreadable file. If it is not `remote`, it is either `privileged` or `null`, and `null` means unclassified. Keep in mind that the server normally works out `reach` when a version is stored, under the rules of that time, so an older version's value can understate its reach.